Responses that never contain a `thinking` block are expected when a Claude Messages API request goes to `claude-opus-4-8` (Claude Opus 4.8) or `claude-opus-4-7` (Claude Opus 4.7) with no `thinking` parameter, because nothing has turned thinking on. A developer who wants these two models to think must ask for it in the request. Legacy manual extended thinking, which uses a `budget_tokens` value, is not available on them and returns a 400 error. The supported setting is adaptive thinking, written `thinking: {"type": "adaptive"}`.